**I'm new to in-house work and we've never written our positions down. I figured the commercial-legal plugin's setup only cares about money terms like liability caps. Is that all it asks?**

No, it goes further. When a team has no playbook, the cold-start interview of the commercial-legal plugin in Anthropic's claude-for-legal repository also covers term and termination: how much notice you need for termination for convenience, the longest notice-to-cancel you'll accept on auto-renewal, and whether termination fees are ever acceptable. It sorts governing law into preferred, acceptable and never. It also asks about "the one thing": "If a contract has exactly one problem that would make you refuse to sign it, what is it?"